Sometimes a Claude Managed Agents agent has to reach an MCP server protected by OAuth under its own identity, and the developer would prefer not to keep a secret for that purpose. A signed grant with a short lifetime makes the call possible with nothing secret to store. It is called a workload authorization grant, a sub-feature of vaults, which hold third-party credentials.